**We deploy managed MCP lists for Claude Code. What about servers people add in the desktop app? Is there a setting for how those lists cover them?**

There is: `desktopMcpServersListScope`. This Claude Code setting chooses where the managed MCP (Model Context Protocol) lists apply to servers added in the desktop app.

It works only in managed settings, the settings your organization deploys. A developer's user file (`~/.claude/settings.json`), the project file (`.claude/settings.json`) and the local file (`.claude/settings.local.json`) are all outside its scope, so the choice is made by whoever deploys your organization's configuration rather than by individual users.